Suppose an application needs to rebuild the memory stores of many agents and finds the allowed rate of new jobs too low. The way to get higher limits is to contact Anthropic support at https://support.claude.com. The jobs in this scenario are dreams, a Claude Managed Agents feature, started in the Python SDK with `client.beta.dreams.create`. For as long as dreams stay in research preview, their creation falls under default rate limits.